**Q: If my Canva autofill job comes back with `status: success` and a design ID, the design is ready to show the business owner, right?**

No. The canva-creator skill in Anthropic's small-business plugin (in the knowledge-work-plugins repository) tells Claude not to present a design on the strength of `status: success` and a `result.design.id` alone. A job with both can still render stock landscape graphics. The skill's gotchas file gives an example in which 3 of 4 designs in the carousel came out that way.

After the job succeeds, the skill has Claude export each design to a permanent PNG via `POST /exports` (or the `export-design` MCP tool) and look at it. The PNG must show real assets, not Canva's default landscape, gray rectangles or lorem-ipsum text. Only designs that pass this visual check go to the owner.